Rachel, a data engineer, has a loader that saves each downloaded dataset file to disk, reopens it, and says nothing useful when a download fails. She wants something tidier for a Claude chatbot's news data.

The Claude Cookbook tutorial "How to build a RAG system using Claude and MongoDB" (March 6, 2024) reads each Parquet file in memory. Its Python loop sends the Hugging Face token as a bearer header with `timeout=60`. On status 200 it wraps the content in `BytesIO`, which treats bytes like a file, and parses it with pandas. Any other status prints the URL and code:

```python
from io import BytesIO
import pandas as pd
import requests

headers = {"Authorization": f"Bearer {hf_token}"}
all_dataframes = []
for parquet_file_url in parquet_file_urls:
    response = requests.get(parquet_file_url, headers=headers, timeout=60)
    if response.status_code == 200:
        parquet_bytes = BytesIO(response.content)
        df = pd.read_parquet(parquet_bytes)
        all_dataframes.append(df)
    else:
        print(
            f"Failed to download Parquet file from {parquet_file_url}: {response.status_code}"
        )
```